# Platform guide: one Go MCP server on macOS, Linux and Windows

A team that uses a Model Context Protocol (MCP) weather server written in Go across operating systems will find that Claude for Desktop's setup varies in three places: where the config file lives, how to print the project path, and how to write that path.

The build command comes first. In the project directory, `go build -o weather .` compiles the server and leaves the binary at `./weather`. Claude for Desktop launches the server by running the compiled binary.

| | macOS | Linux | Windows |
|---|---|---|---|
| Config file | `~/Library/Application Support/Claude/claude_desktop_config.json` | `~/.config/Claude/claude_desktop_config.json` | `$env:AppData\Claude\claude_desktop_config.json` |
| Print project path | `pwd` | `pwd` | `cd` in Command Prompt |
| End of `command` path | `weather` | `weather` | `weather.exe` |

On every platform, create `claude_desktop_config.json` if it isn't there yet. With VS Code installed, you can open it from a terminal. On macOS, the space in the folder name is escaped:

```bash
code ~/Library/Application\ Support/Claude/claude_desktop_config.json
```

In PowerShell on Windows, use:

```powershell
code $env:AppData\Claude\claude_desktop_config.json
```

Windows has two extra rules for the path inside the JSON. Separators are either doubled backslashes (`\\`) or forward slashes (`/`), and the `.exe` extension must be included:

```json
{
  "mcpServers": {
    "weather": {
      "command": "C:\\ABSOLUTE\\PATH\\TO\\PARENT\\FOLDER\\weather\\weather.exe"
    }
  }
}
```

Restart Claude for Desktop once the file is saved.